**Q: Hobby developer here, and I really don't want to run a server. Can my iPad app call Claude on its own without a secret key baked into the binary?**

Yes, with App Attest. It is an authentication method for iOS and macOS apps that call the Claude API straight from the device. Your app ships with no API key, you have no proxy to operate, and the usage is billed to your workspace in the Claude Console.

It works only when the app sends its requests to the Claude API at `api.anthropic.com`. Apps use App Attest through the Claude for Foundation Models Swift package, which is in beta, requires the OS 27 betas, and might change its APIs during the beta.